**Sensitive data in Claude Code's memory dump**

File names and other names from your data end up in one of the two files that Claude Code's `/heapdump` memory command produces. The full conversation and credentials are in it as well under either of two conditions: the `--with-text` option was used, or the version predates v2.1.359. The file to withhold from other people and from public issues is `<session-id>.heapsnapshot`.